At a small game studio, Tomasz is the one engineer who approves infrastructure changes. Every edit to the studio's infrastructure gets read by a colleague, previewed, and only then carried out. He would like changes to the studio's Claude setup to pass through that same routine rather than a separate one.

The Anthropic Terraform provider, which Anthropic released in beta according to its Dec 3, 2026 changelog entry, fits this need. It manages Claude Platform resources as code, and Anthropic states that changes "follow the same review, plan, and apply steps as the rest of your infrastructure." For Tomasz, a change to a Claude Platform resource is reviewed, then planned, then applied, just like any other change his team makes. He gets the provider from the Terraform Registry with `source = "anthropics/anthropic"`, keeping in mind that resource types and arguments can change during the beta.